A hobbyist who built a rules-lookup helper for a card game published a tutorial about it. His helper is an agent that greps rulebook files and edits a cheat sheet. One commenter asked a trivia-style question: does HIPAA eligibility get decided tool by tool, so that an agent using only the file tools would count differently from one with a shell?

It does not. The helper runs on Claude Managed Agents, a beta product whose built-in agent toolset supplies `bash`, `read`, `write`, `edit`, `glob`, `grep`, `web_fetch` and `web_search` for Claude to use autonomously. The HIPAA status of Claude Managed Agents is "Not eligible", and that status applies to all Managed Agents sub-features. The agent toolset is one of them, so it is excluded as a whole. Limiting the agent to `grep` and `edit` leaves the answer unchanged.